**Best method first on the Cookbook RAG chart, right?**

I assumed the comparison plot in the Claude Cookbook RAG guide lists the winner first.

**Answer:** It's the reverse. The Python helper `plot_performance` in the "Retrieval augmented generation" guide (July 2, 2024) sorts methods in ascending order of end-to-end accuracy, the share of generated answers judged correct:

```python
results.sort(key=lambda x: x["end_to_end_accuracy"])
```

The least accurate method therefore comes first and the most accurate comes last. The chart is a grouped bar chart built with matplotlib and seaborn. Each of the five metrics (average precision, recall, F1, mean reciprocal rank and end-to-end accuracy) gets a group, with one bar per method inside it. Every bar carries its value to two decimals, and `plt.ylim(0, 1)` fixes the y-axis from 0 to 1.